**How can I tell that my eval's train/test split is fair before I start optimizing a Claude prompt? And doesn't a random split waste effort on cases that already pass?**

Compare the two means at baseline. The train mean and the test mean should agree within noise. If they don't, re-draw the split before round 1 of the hillclimb, the first of your iterative rounds of score improvement. The draw should be random and stratified by `tags[0]`, the first tag on each case.

A random split doesn't stop you from concentrating on what is broken. The analyzer, the step that studies results and proposes fixes, can still focus on the failures within the train set while train itself stays representative of the whole population.